# Questions and answers: hooks in a Claude Code subagent file

**What does a hook look like in subagent frontmatter?**
Subagents use the same YAML format as skills. This block comes from a skill named `secure-operations`, described as "Perform operations with security checks", and it runs a security validation script on `PreToolUse` events that match `Bash`:

```yaml
hooks:
  PreToolUse:
    - matcher: "Bash"
      hooks:
        - type: command
          command: '"${CLAUDE_PROJECT_DIR}"/scripts/security-check.sh'
```

**Does the hook stay active after the subagent is done?**
No. Claude Code removes a subagent's hooks when it finishes, and they fire only during its run.

**What happens to a `Stop` hook placed there?**
Claude Code turns it into `SubagentStop`, which is the event for a subagent completing.

**Why did a project subagent's hooks stay silent in a `-p` run?**
They depend on the workspace trust dialog. Until you accept it for the folder the agent file came from, the hooks don't run, and starting a `-p` session isn't treated as acceptance.

**Is an agent hook the same thing?**
No. An agent hook is a kind of hook handler, and it shares two fields with prompt hooks on top of the common ones. The required `prompt` field holds the text sent to the model. The optional `model` field picks the evaluating model and falls back to the one Claude Code uses for background functionality.

**How does `prompt` get the event's data?**
Write `$ARGUMENTS`, which stands in for the hook input JSON. For literal text, add a backslash: `\$1.00` comes out as `$1.00`.